**Building a Claude Managed Agents session browser with Next and Previous buttons. Does the list endpoint go both ways?**

It does. `GET /v1/sessions` in Claude Managed Agents (beta) returns paginated results, and the `limit` query parameter controls how many sessions come back per page. Navigation relies on two cursors from the response. For your Next button, send the `next_page` value as the `page` parameter of the following request. For Previous, send `prev_page` in that same `page` parameter. The cursors also tell you when to disable a button: `next_page` is `null` once no more results remain, and `prev_page` is `null` while you are on the first page.